**How to classify text into categories with Claude and get JSON back**

These steps follow the text classification example in the Claude Cookbook's JSON extraction recipe (April 3, 2024), which uses the Anthropic Python SDK and `claude-haiku-5-5`. The method relies on tool use: you define a tool, Claude calls it, and the call's arguments hold the classification.

1. Define `print_classification`. Its `input_schema` requires one property, a `categories` array. Every element is an object with a required string `name` and a required number `score`, whose description gives the range 0.0 to 1.0.

```python
tools = [{
    "name": "print_classification",
    "description": "Prints the classification results.",
    "input_schema": {
        "type": "object",
        "properties": {
            "categories": {
                "type": "array",
                "items": {
                    "type": "object",
                    "properties": {
                        "name": {"type": "string", "description": "The category name."},
                        "score": {"type": "number", "description": "The classification score for the category, ranging from 0.0 to 1.0."},
                    },
                    "required": ["name", "score"],
                },
            }
        },
        "required": ["categories"],
    },
}]
```

2. Put the text inside `<document>` tags, tell Claude by name which tool to use, and list the categories in the same prompt. The schema above contains no category names.

```python
text = "The new quantum computing breakthrough could revolutionize the tech industry."
query = f"""
<document>
{text}
</document>
Use the print_classification tool. The categories can be Politics, Sports, Technology, Entertainment, Business.
"""
```

3. Send `query` and `tools` to `client.messages.create`. This example leaves `tool_choice` unset, as the recipe's sentiment example also does, and names the tool only in the prompt.

4. Take the `input` of the `tool_use` item named `print_classification`.

For the quantum computing sentence, `claude-haiku-5-5` scored every one of the five categories. Technology got 0.95 and Business 0.3, while Politics and Entertainment each got 0.02 and Sports 0.01. Those values do not sum to 1.0, so code that reads them should not assume the scores are shares of a single total.